**First-time HIPAA enablement and Claude mobile app access**

Starting December 2, an organization that enables HIPAA for the first time begins with access from the Claude mobile apps blocked, under the option called Block all mobile apps. Every other organization begins with those apps unrestricted, under the option called No restriction. Both are starting values of the Mobile app restriction setting, found in Organization settings and controlled by Owners on Team and Enterprise plans.